The platform team behind a real-estate listings app keeps its access setup in code. Its sync script downloads the entire list to inspect one entry, and it retires and recreates an entry whenever something has to change.

Both workarounds are unnecessary, because the Claude Admin API addresses each Workload Identity Federation (WIF) federation rule individually. A federation rule (`fdrl_...`) binds a registered identity provider, called an issuer, to a service account, the non-human identity that federated tokens act as. One path serves both needs: `GET /v1/organizations/federation_rules/{rule_id}` reads the rule, and `POST` on the same path updates it. Requests go to `https://api.anthropic.com` with the API version header and an `org:admin` OAuth bearer token. Updates have one limit: an OAuth-authenticated caller can modify only rules whose `oauth_scope` is `workspace:developer` or `workspace:inference`. Other rules are changed in the Claude Console.